Overall scores can hide the fact that a lower-ranked applicant is stronger on something the business owner cares about. One sample shortlist shows how to surface this: Marcus scores 89, Dana 84 and Priya 81 against the scoring rubric, yet Dana is flagged as lower on rooftop work and higher on customer contact, a criterion the owner weighted at 20. The message calls that "worth a look if that's the bigger gap on the crew", so the owner makes the call. These sample candidates appear in the approved example of presenting a ranking in the gotchas file of the hiring-screener skill, part of Anthropic's small-business plugin.